**People keep telling me to mix multi-agent patterns, but I'd love concrete combinations. What do hybrids look like in practice?**

Two are described in Anthropic's post on multi-agent coordination patterns from April 10, 2026. The first, which it calls a common hybrid, runs the overall workflow as orchestrator-subagent, with a coordinator dispatching subtasks, and uses shared state, a store all agents read and write, for one collaboration-heavy subtask. The second uses a message bus, the publish-and-subscribe layer, to route events, and puts agent team-style workers behind it to handle each event type. Agent teams are the pattern intended for sustained, multi-step work on independent subtasks.